**Review of a rollout plan for Claude default models**

An admin on the Claude Enterprise plan drafted four steps for giving a support team its own starting model. Each step is followed by the reviewer's comment.

*Step 1: "Any team lead will configure this."*
Default model settings are managed by Primary Owners, Owners, and members whose custom role grants the Identity & Access permission. Assign the work to one of them. The organization-wide settings are in Organization settings > Models.

*Step 2: "Create the Support role; it will start on Claude Sonnet 4.6."*
Creating the role isn't enough. A custom role is set to "Organization default" until someone chooses a model for it. Open the role, go to the Models tab, select Sonnet 4.6 under Default model, and click "Save role." Confirm first that the role has access to Sonnet 4.6, because only models the role can access are selectable.

*Step 3: "Support agents should return to Sonnet 4.6 in each new conversation."*
Use the role's own switch. A custom role that sets a default model has "Always start with the default model and effort level" in the role editor. Choose the default model on the Models tab, turn the switch on, and click "Save role."

*Step 4: "Lower the organization's effort cap for the default model, and keep the default effort level where it is."*
These two goals can conflict. The effort cap is the highest effort level the organization allows on a model, and the default effort level, at which new conversations on the default model start, can't be above it. Dropping the cap below the current default effort lowers the default effort to the cap. Decide on the cap first, then pick a default effort at or under it.